`"workflows": {"type": "enabled"}`, set inside a `multiagent_20261001` block, makes a Claude Managed Agents (beta) agent capable of starting dynamic workflow runs. The setting should always be paired with a line in `system` that states when a run is called for, since the agent should be prompted to use the capability:

```python
agent = client.beta.agents.create(
    name="Source Checker",
    model="claude-opus-5-6",
    system="You check sources. When asked to check many sources, start a workflow run. Check one or two yourself, without a run.",
    multiagent={"type": "multiagent_20261001", "workflows": {"type": "enabled"}},
)
```